A data-migration agent runs long copy jobs and tidies its own conversation history: it trims old results and prunes calls after a summary. It uses async tools on the Claude API, where a slow call is answered right away with `status: "running"`, along with preserved thinking, which applies a prefix check to the conversation.

That tidying is risky, because some edits can fail the check. They include:

- adding the wait tool entry, or editing it;
- editing a result that comes before a response with a thinking block;
- after a compaction summary, dropping or editing a call that was still running at that point, or that call's latest result before it.

A copy job in progress at compaction should therefore keep both its call and that latest result intact. Sending running results and late results passes the check. What happens after a failed check depends on the model.